In Anthropic's small-business plugin, the grow-pipeline skill describes Apollo (or Clay) plus HubSpot as its full connector path, yet it tells Claude not to treat a missing Apollo connection as a blocker. The skill calls web research combined with a customer export "a designed path," so the prospecting run goes ahead on those inputs when Apollo is absent.